# Decision guide: matching a symptom to its fix in the ElevenLabs <> Claude voice assistant

Developers running `stream_voice_assistant_websocket.py`, the WebSocket streaming voice assistant from the ElevenLabs <> Claude cookbook in anthropics/claude-cookbooks, can use the error they see to pick the right fix from the cookbook's troubleshooting advice.

**If the error resembles `ImportError: PortAudio library not found`, or audio playback fails,** treat it as a dependency issue. Install PortAudio and FFmpeg at the system level, then run `pip install -r requirements.txt` again to reinstall the Python packages.

**If the error is `OSError: [Errno -9999] Unanticipated host error`, or the microphone is not accessible,** treat it as a permissions problem. A Mac user enables Terminal (or the Python IDE) under System Preferences → Security & Privacy → Privacy → Microphone. A Windows user enables microphone access for Python/Terminal under Settings → Privacy → Microphone. The cookbook supplies a one-line test of the microphone setup that prints what sounddevice's `query_devices()` returns:

```bash
python -c "import sounddevice as sd; print(sd.query_devices())"
```

**If there are connection errors, timeouts or stream interruptions,** the cookbook files them under WebSocket connection failures and gives four checks:

1. Confirm that the internet connection is stable.
2. Verify that the firewall isn't blocking WebSocket connections (port 443).
3. Try turning off a VPN or proxy temporarily.
4. Make sure API rate limits aren't being exceeded; the ElevenLabs dashboard shows usage.

Should the trouble continue, the cookbook directs developers to ElevenLabs Status at status.elevenlabs.io for service updates.